Amazon Bedrock support in the Anthropic CLI (`ant`) needs version 2.15.0 or later. Either the `ANTHROPIC_BEDROCK_REGION` environment variable or the `--bedrock-region` flag triggers it. Within the CLI's first-match-wins credential order, the Bedrock check sits late: it comes after the Microsoft Foundry settings and just before the active or default profile stored on disk.